The webhooks subscriptions reference in the Zoom plugin, which lives at `partner-built/zoom-plugin` in Anthropic's `knowledge-work-plugins` GitHub repository, says that a Zoom integration is not limited to a single webhook subscription. A subscription pairs an HTTPS endpoint with a list of Zoom event types. The reference gives four reasons to create several of them: sending different events to different endpoints, separating production and development endpoints, organizing by event type, and routing events to different microservices.